The `citations.enabled` setting is written on each `search_result` block (a block of developer content that Claude can cite), but the Claude API requires it to be uniform across a request. All search results in one request must use the same value. A request can have citations enabled on every result or disabled on every result, and a mix of the two is not allowed.